**What's the order of operations for a canary-style plugin launch?**

*I've done staged rollouts elsewhere. In the Claude Enterprise Plugins API, how do I go from support team only to the full organization?*

Use installation settings, which control who can use an organization-owned plugin.

1. Keep the organization-wide value at `not_available`.
2. Give the support group its own setting, such as `auto_install`, with `POST /v1/organizations/plugins/{plugin_id}/installation_settings/{target}`. Here `{target}` is the group's `rbac_group_` ID. Only that group's members get the plugin.
3. When the trial is done, set the organization-wide value first.
4. Then send `DELETE /v1/organizations/plugins/{plugin_id}/installation_settings/{target}` with the group's ID, so the group follows the organization again.

Skipping the last step leaves the group's setting in force, and it replaces the organization-wide value for those members. The changes need the `write:plugins` scope.